# Worked example: test and production organizations for Claude Desktop 3P on Microsoft Foundry

A company with no Claude organization wants two Enterprise Admin Console organizations, one for testing and one for production. Both should use one single sign-on setup, and Claude Desktop should send model requests to Microsoft Foundry.

**Step 1: request the first organization.** The company names an IT lead as Primary Owner. No organization has verified her email domain yet, so the test organization starts with its own sign-in settings.

**Step 2: verify the domain before asking again.** The company verifies the Primary Owner's email domain in the test organization first. Order matters, because organizations with separate sign-in settings can't verify the same domain.

**Step 3: request production with the same Primary Owner.** Naming the same person is how organizations share single sign-on and verified domains. When a Claude organization has verified the domain and its Primary Owner is named, the new organization uses the same single sign-on connection, SCIM directory, and verified domains, and the existing organization is unchanged. A company that already had such an organization would have named its Primary Owner from the start.

**Step 4: set membership per organization.** How people join and which identity provider groups apply remain separate choices. The test organization keeps the default **Invite only** setting, and production uses SCIM provisioning.

**Step 5: connect Foundry.** On **Organization settings > Desktop 3P > Connection**, the IT lead sets **Credential kind** to **Interactive sign-in** and enters **Entra ID tenant ID** and **Entra ID client ID**. She skips **Entra ID sign-in flow**, which is optional.